A new veterinary nurse starts on Monday, and a receptionist has changed roles. Hannah, the practice manager at the animal clinic, needs one staff entry added and another corrected. She asks a colleague whether an AI assistant connected to their HR system can make changes or can only look things up.

The Zoho People MCP connector, which is listed on the Claude Marketplace and lets AI assistants work with employee and HR data in natural language, can make changes, on one condition. Its listing states: "With the required permissions, it can create, update, and manage employee and HR records."

Adding the nurse means creating a record, and correcting the receptionist's role means updating one, so both jobs are within what the listing describes. Both also depend on that condition. Hannah should confirm that the connector has the required permissions before she counts on it for either change.